The Compliance API Activity Feed retains activities for 6 years, and Access Transparency events on the feed follow that retention. The transparency log (beta), Anthropic's append-only signed record of an organization's Access Transparency events, works differently: it has no expiry at all. Customers also cannot change it. Every transparency log endpoint is read-only, which leaves no way to delete an entry or to amend one.